**"Ephemeral" sounds short-lived. For a one-hour Claude prompt cache entry I guessed `type: "persistent"` or `type: "1h"` in Ruby. Which is it?**

Neither guess is right, because the type stays `"ephemeral"`. In the Anthropic Ruby SDK the prompt cache marker is `cache_control: { type: "ephemeral" }`, and the 1-hour TTL (time to live) form is the same hash with one extra key, `ttl`:

```ruby
cache_control: { type: "ephemeral" }             # basic marker
cache_control: { type: "ephemeral", ttl: "1h" }  # 1-hour TTL
```

On a system prompt, the marker sits on the last text block of the `system_:` array:

```ruby
system_: [
  { type: "text", text: long_system_prompt,
    cache_control: { type: "ephemeral", ttl: "1h" } }
]
```

The duration is the string `"1h"` under `ttl`, and `type` doesn't change.